Claude Design is a tool for producing any kind of visual communication, and its team stopped describing it as just a tool for product mockups. Its output includes slide decks, landing pages, one-pagers printed as a PDF, emails, animations and visuals for sharing on social media. Nate Parrott, the Anthropic product designer who built it, calls it "one click above product design": the user collaborates with Claude on visuals whose main job is communication and ideation.